**Does a missing Console option mean self-hosted deployments have no memory?**

*A colleague told me scheduled agents on self-hosted environments can't use memory stores, because the Console never offered him the choice. Is he right?*

He saw a real limit but drew the wrong conclusion. In Claude Managed Agents (beta, header `managed-agents-2026-04-01`), a scheduled deployment that targets a self-hosted environment can attach `memory_store` resources, with an SDK worker required. The gap is in the Console: its deployment form doesn't offer memory stores for self-hosted environments. Attach them through the API or an SDK instead. Deployments are created at `POST https://api.anthropic.com/v1/deployments`, or with `client.beta.deployments.create` in the Python SDK.